**Parsing a refusal when the code may be absent**

A parser for Claude API refusals on `/v1/messages` needs two paths under linked billing (Claude Platform OAuth beta). For the `401` and `503` errors there is no code to read, so it compares the HTTP status and `error.type`. For coded refusals it descends through the body: top-level `type: "error"`, then an `error` object with a `type` like `billing_error` and a `message`, then a nested `details` object. The specific code, for instance `linked_organization_spend_limit_reached`, sits at `error.details.error_code`.